**Recognizing a record with an `estrg_` ID**

An ID starting with `estrg_`, as in `estrg_01SDCCSbTxrXDpWc1phhtcfK`, appears in the `id` field of a Claude API record whose `type` is `"external_storage"`. In the example response, that record also carries the timestamps `created_at` and `updated_at`, a `display_name`, a `provider_config`, a `setup_template_version` of `"2"`, a `user_profile_id` beginning with `uprof_`, and a nested `status`:

```json
"status": {
  "type": "pending_configuration"
}
```

Such records are External Storage objects, returned in the `data` array of the beta List External Storage endpoint, `GET /v1/organizations/external_storage`.